An ID beginning with `ekey_` arrives in a chat message from a colleague, along with a request: make the workspace behind the company's auction-listing writer use this encryption key. The Python developer who receives it looks for an "attach" method on the key and finds only `create` and `validate`.

That ID identifies a customer-managed encryption key (CMEK), which the Claude Platform Admin API calls an external key. Attaching it is done from the workspace side, as an ordinary workspace update. The workspace ID is the first argument, and the key's ID goes in `external_key_id`:

```python
client.beta.organization.workspaces.update(
    "<workspace-id>",
    external_key_id="ekey_...",
)
```

The developer replaces both placeholders with the real IDs. The `client.beta.organization` accessor, which holds the Admin API, is available in Python SDK releases from August 26, 2026 on.